**Where a forward proxy setup hands off: the continuation rules for an MCP tunnel**

Setting up an HTTP forward proxy for a Claude Enterprise MCP tunnel is a detour from some other task, such as a first install, a repair or a change to a live stack. The detour ends when the network team has supplied the required proxy settings, including the rule for all forward proxies that the connection has no time or size limit. The operator then rejoins the main task at one of four points.

The cases are tested in order, and the first match decides:

1. A setup that failed is run again.
2. A new install begun with the steps to add a cluster or add a host resumes those steps where it paused.
3. Any other new install follows the Helm or Docker Compose setup, from the beginning or from the stopping point.
4. A running stack applies the change.

Cases 2 and 3 leave the forward proxy procedure entirely. Cases 1 and 4 continue, with case 1 waiting until setup passes. Their remaining work is to revoke any setup token, check the tunnel's certificate authorities (CAs) and run the tunnel client's `doctor` check.

Timing matters for the token. Whoever holds a setup token can add or revoke a CA on the tunnel until the token expires or is revoked. An Owner therefore revokes it under **Setup tokens** on the tunnel's page as soon as setup passes. The Helm and Docker Compose setups in case 3 include this revocation.

Case 1 carries one more obligation. A passing rerun doesn't complete the interrupted work, so the operator finishes the install or procedure that failed, and afterward the remainder of the repair being followed.